Beatriz administers Claude Code for a company that routes it through a Claude apps gateway with spend limits. Engineers keep messaging her to ask how much budget they have left.

She can hand out a Claude Code status line script, which reads session JSON on stdin and prints to the bar at the bottom. Behind the gateway, `rate_limits.spend_limit.used_percentage` shows how much of the spend limit is used, and `rate_limits.spend_limit.resets_at` shows when its period resets. Both require Claude Code v2.1.251 or later. `used_usd`, `limit_usd` and `period` in the same object give the estimated spend and the limit in US dollars, plus the limit's period. Those three can be absent and require v2.1.284 or later on both Claude Code and the gateway.

```bash
#!/bin/bash
jq -r '.rate_limits.spend_limit // empty |
  if .used_usd != null and .limit_usd != null
  then "$\(.used_usd) of $\(.limit_usd) \(.period // "")"
  else "\(.used_percentage)% of limit" end'
```